Staring at an empty rules list, the developer of a flower-delivery chat wonders whether he is supposed to invent the assistant's limits himself. The prompt already covers bouquets and delivery zones and includes sample dialogues.

Anthropic's customer support agent guide says that a Claude support prompt should also include important instructions outlining dos and don'ts for how Claude interacts with the customer. It names two places these might come from: brand guardrails and support policies. The florist probably has both, so the developer asks marketing and the support team for them and rewrites the relevant points as a numbered list, in the form of the guide's Python constant `ADDITIONAL_GUARDRAILS`:

```python
ADDITIONAL_GUARDRAILS = """Please adhere to the following guardrails:
1. Only describe bouquets listed in our offerings.
2. Do not guarantee an exact delivery hour.
3. Do not mention any competitor's products or services.
"""
```

In his list, rule 2 comes from a support policy and rule 3 from the brand team. The string is then joined with the other prompt parts.